# Worked Example: Reading a `javascript_exec` Call in the Claude API

Consider this tool use block from the browser toolset of the Claude API's beta Messages endpoint. Its type is `BetaBrowserJavaScriptExecToolUseBlock`, and the `id` value is illustrative.

```json
{
  "type": "tool_use",
  "id": "call_01",
  "name": "javascript_exec",
  "toolset_name": "browser",
  "input": {
    "text": "document.title"
  }
}
```

**The envelope.** `type` is `"tool_use"`, `toolset_name` is `"browser"`, and `name` identifies the action. The `id` is a string that matches `^[a-zA-Z0-9_-]+$`. The blocks for `hold_key`, `hover` and `key` are built the same way, with only `name` and the `input` type changing.

**The script.** The `input` is a `BetaBrowserJavaScriptExecInput`, and its `text` string carries the JavaScript to execute in the page context. Code run this way can reach the DOM, `window` and page variables, which is why `document.title` is available.

**The result.** The action hands back the value of the last expression. Here that expression is `document.title`, so the page's title is the value. The reference says to write the expression to be evaluated and warns: do NOT use `return`. Writing `return document.title` breaks that rule.

**The missing `tab_id`.** This optional field takes a string or null and names the tab to act on. The example leaves it out, so the script runs in the active tab.

**The missing `caller`.** Also optional, `caller` has the type `BetaToolUseCaller`. When present, it tells which party invoked the tool call: either the model directly or a server tool acting on the model's behalf.